**Q: I've only got someone's GitHub username from a community thread. I figured I could paste it in and the Common Room plugin would find their contact record. Right?**

That won't work as a lookup key. According to the contact-research skill in the Common Room plugin, no Contact filter in Common Room accepts a handle, whether it comes from LinkedIn, Twitter/X or GitHub. Given only a handle, the skill has Claude ask you for something it can filter on: an email address, or a name and company. An email is matched with `memberEmail`, and a name and company with `fullName` and `companyWebsite`, so having either one ready saves a round trip.